**Cloud scheduled tasks**

Cloud scheduled tasks in Claude Code automate work in three ways: on a schedule, via API call, or in response to GitHub events. Each scheduled or triggered run executes as a cloud session, which is a Claude Code session running on cloud infrastructure. Cloud sessions count toward your plan's usage limits alongside the rest of your Claude and Claude Code usage.